Going over the scope of a request and the fields being asked for, together with the assistant, is what users are told to do before running a credit-consuming action such as an enrichment or a search export in Claude. The advice comes from the Claude marketplace listing for FullEnrich, and it has a specific reason behind it: no separate confirmation gate before spending is enforced by the FullEnrich MCP tools.